Drafting replies that the user then sends is one of the jobs that a Claude marketplace plugin gives Claude Code skills for. Alongside the drafting, those skills help Claude Code read sources such as Mail and Teams on a Mac or Windows PC by way of the LMCP connector, and the LMCP app is needed to use them. The plugin offering these reply-drafting skills is Colibird.